# ID token or access token? Choosing `bearerTokenType` in Claude Desktop on 3P

When Claude Desktop on 3P uses `inferenceGatewayOidc` (available since 1.6889.0, now deprecated in favor of `inferenceIdpOidc` but still working), a token from your external identity provider becomes the Bearer credential for the gateway. The `bearerTokenType` attribute selects which token that is. In both modes the gateway has to verify the audience (`aud`), the claim naming who the token is meant for. A gateway that skips the check accepts any token from your tenant.

| | `id_token` (default) | `access_token` |
| - | - | - |
| Audience | `clientId` | Must be the gateway, proxy or server |
| API scope in `scopes` | Not called for | Add it |
| `offline_access` on scopes you set | Not added | Added unless turned off |

**Choose `access_token`** when the gateway, proxy or server validates tokens as an OAuth resource server. Add its API scope to the space-separated `scopes` string. With Microsoft Entra ID the scopes decide the audience, so include one such as `api://<server-app-id>/.default`. The boolean `appendOfflineAccess` defaults to `true` and adds `offline_access`, which makes the provider return a refresh token for silent refresh. Disable it only when the authorization server rejects `offline_access` as an unknown scope, and in that case list the server's own refresh-token scope in `scopes`.

**Keep `id_token`** when the gateway checks for an audience equal to `clientId`, the OAuth client ID of the desktop app registration. If `scopes` is unset, the browser sign-in asks for `openid profile email offline_access`. A custom list is not extended in this mode, so write `offline_access` into it yourself. Users otherwise have to sign in again each time the token expires.